After a stretch with your encryption key turned off, two things won't be as you left them in Claude. Any request that failed in the meantime stays failed, with no retry, and retention periods kept running throughout. What does return is access to the data under the key. You get it back by re-enabling the customer-managed encryption key (CMEK) in your key management service, or by giving Anthropic access to the key again if you had removed it.